A solo developer is building an app with speech, generated content and 3D graphics, and her one long conversation with a coding agent keeps mixing the parts together. Bedirhan Keskin handled a similar spread of work when he built Medkit, the medical training simulator that won first place in Anthropic's Built with Opus 4.7 Claude Code hackathon.

He divided the project across four separate Claude Code sessions: one for the voice engine, one for content generation, one for the 3D game layer and one for the core app. The split kept each session's context clean and let him make progress on all four at once. He also followed a "talk, don't type" approach, working almost entirely by voice. To copy his setup, the developer would open one session for each major part and run them side by side.